**Does Claude Code installed through npm run on Node?**

Running `claude` after an npm install starts a native executable that does not itself call Node. It is the same program a user gets from the standalone Claude Code installer. npm serves as the delivery route: it downloads the executable as a per-platform optional dependency, and a postinstall step then links it where it belongs. One such dependency is `@anthropic-ai/claude-code-darwin-arm64`, pulled in by the main package, `@anthropic-ai/claude-code`.